**Server errors during a Claude Tag session in Slack**

When the API behind a Claude Tag session keeps returning errors, the work survives, and Claude can try again by itself. No action is needed as long as Claude says it will retry automatically; someone who would rather not wait can mention Claude in that same Slack thread to bring the retry forward. The notice for this situation begins "I hit repeated API server errors" and names a wait of about 2 minutes.